**Q: Can the TRES cost basis skill give me something nicer than chat output, and how will it format the dollar amounts?**

The tres-cost-basis skill in the TRES Finance plugin for Claude Code recommends generating an HTML dashboard file. It contains styled tables for both asset groups (assets with cost basis data and assets that have a balance but none) plus a summary of financial issues. The skill says to save the file to the outputs folder and share the link with you.

Fiat amounts follow three tiers: values >= $1M appear as "$X.XXXM", values >= $1K appear as "$X.XXK", and anything smaller appears as "$X.XX". Gains carry a "+" prefix and losses carry a "-" prefix.